Flat-pack furniture buyers get assembly help from a TypeScript chat assistant. Claude (claude-opus-5-6) fetches the whole manual for a wardrobe once, and the customer then asks about step after step. The developer wants that fetched manual cached.

Setting `cache_control` on the tool result enables prompt caching for it. The TypeScript SDK's tool runner, a beta helper created with `client.beta.messages.toolRunner` that handles the tool-calling loop, lets you set it in place:

```typescript
for await (const message of runner) {
  const toolResultMessage =
    message.stop_reason === "tool_use" ? await runner.generateToolResponse() : null;

  if (toolResultMessage && typeof toolResultMessage.content !== "string") {
    for (const block of toolResultMessage.content) {
      if (block.type === "tool_result") {
        block.cache_control = { type: "ephemeral" };
      }
    }
  }
}
```

The guard skips turns with no tool results as well as content that is a plain string. Nothing has to be pushed afterwards, because the runner appends the assistant message and the mutated response itself.